**Verbose logs from a mobile Zoom Video SDK app**

To get verbose logging from an iOS or Android app using the native Zoom Video SDK, a developer sets two properties, and the names are the same in Swift and Kotlin. One switches logging on; the other supplies a prefix for the log files. The Zoom plugin for Claude shows the Kotlin form this way in its testing guide:

```kotlin
val initParams = ZoomVideoSDKInitParams().apply {
    enableLog = true
    logFilePrefix = "videosdk_debug"
}
```

Both `enableLog` and `logFilePrefix` belong to the `ZoomVideoSDKInitParams` object.